A company encrypts its Claude data with its own customer-managed key. A developer writing a sync job wants an alert when the key stops working, so she scans transcript messages for a per-message sign of a revoked key. The key becomes unusable, and the alert stays quiet.

The signal arrives at the HTTP level. With an unusable customer-managed encryption key, the Claude Compliance API's local session messages endpoint (`GET /v1/compliance/apps/sessions/local/{session_id}/messages`, Claude Enterprise only) returns 503 Service Unavailable. The job needs to watch for that status.

A per-message value does exist: `cmek_key_revoked`, a `provenance.reason` for messages marked `content_unavailable`. It is reserved for content encrypted under the organization's key when that key is unavailable, for example revoked. The endpoint does not currently return it because the 503 is produced instead. Keep a branch for it anyway, for forward compatibility.